**An agent that adjusts its reasoning after each tool result**

Imagine an agent on the Claude API that inspects every tool result and reconfigures thinking before sending the next request. The requests succeed, yet some responses arrive without any thinking. That pattern fits a known rule: the API can quietly drop thinking for a request when the configuration shifts in the middle of a tool loop. Hold the `thinking` setting steady until the turn is over, and apply the new value before the following turn.